**Checking who signed a Claude Code binary**

To confirm that a downloaded `claude.exe` is signed, a Windows user runs `Get-AuthenticodeSignature .\claude.exe`, and the expected signer is "Anthropic, PBC". A Mac user checks the `claude` file with `codesign --verify --verbose ./claude`; that binary is signed by "Anthropic PBC" and notarized by Apple. Both commands inspect Claude Code's platform-native code signatures. These exist only where the platform supports them, and they supplement the signed release manifest, the file of checksums that Anthropic signs with its GPG key.